Only the model ceilings matter to the load balancer of a trivia-game backend. Today it downloads every Claude limit entry and discards those whose model list is empty, which is an indirect way to guess what kind of entry each one is.

The Rate Limits API states the kind directly. Every entry has a `group` object naming the rate limit group it applies to, and that object always includes `id` and `type`. Examples of `type` are `model_group` for models that share limits and `batch` for the Message Batches API. In Python the value is `entry.group.type`.

The same values work as a filter. `type` is always one of the values of the `group_type` query parameter, which restricts the list to one group type:

```
/v1/organizations/rate_limits?group_type=model_group
```

The endpoint is part of the Admin API and requires Admin API credentials, such as a Console Admin API key.